Blocking outside principals from assuming roles can get in the way of linking an AWS account. Say you've waited a minute, clicked **Try again** in the Verification Portal for Claude Platform, and found that nothing listed under “Couldn’t verify access” describes your case. The question to bring to your AWS admins is whether principals outside your AWS organization are stopped from assuming roles by a resource control policy.